A developer maintains a tool that drafts knowledge-base articles and saves whatever streams in. After arranging for the Claude API to try a second model on declined requests, he deleted his refusal handling, assuming some model would always finish. An editor later finds a half-written fragment saved as an article.

Server-side fallback, a beta (header `server-side-fallback-2026-07-01`), retries a refused request on another model inside the same call, but a refusal remains possible. A stop reason of `refusal` means that no model answered, and the streamed text should be discarded. In the Python SDK the stop reason is read from the `message_delta` event. With `stream` from `client.beta.messages.create` and `stream=True`:

```python
draft = ""
for event in stream:
    if event.type == "content_block_delta":
        if event.delta.type == "text_delta":
            draft += event.delta.text
    elif event.type == "message_delta":
        if event.delta.stop_reason == "refusal":
            draft = ""
```

His tool should save the draft only after this check has run.